"The team has been describing our product differently in chat for weeks, but the official guide hasn't changed. Do those messages count for anything?" A product marketer at a logistics firm asked this before running brand discovery.

In Tribe AI's Brand Voice plugin for Claude Cowork, the discover-brand skill gathers brand material from many platforms and ranks what it finds through source triage, which places each source in a tier. Slack is treated as a conversational source, so it ranks in the CONVERSATIONAL tier. The messages still matter: the skill notes that recent Slack messages may reveal brand changes that have not yet been documented formally. The marketer's new wording may therefore be picked up from chat, and it would carry the CONVERSATIONAL ranking.